**Can I append formatting rules to my tool's output?**

*I'd like Claude to summarize search hits as three bullets. The handiest spot for that rule seems to be the end of the text my search tool returns, right beside the hits. Any downside?*

Yes, so leave the rule out of there. A `tool_result` block, which is how your application returns a tool's output through the Claude API, should hold only the data. Claude is trained to treat instructions that appear inside tool results as potentially untrusted third-party content, and a rule you wrote yourself falls under that treatment once it sits in the result. Claude may decline to act on it or ask the user to confirm it. Return just the hits, and send the bullet rule in a `user` turn after the `tool_result` block or, on supported models, in a mid-conversation system message.